**Q: I keep the books for a small contractor whose owner uses Anthropic's Small Business plugin for payroll. If a number looks off, is there something I can trace back to the time records?**

The XLSX run sheet is built for that. One of the output formats of the plugin's payroll-prep skill is a spreadsheet with one row per person per pay type, so an employee's regular hours and PTO (paid time off) sit on separate rows. It also has a detail tab listing every punch from the time clock. The skill's stated purpose for this layout is that the owner or their bookkeeper can audit any line.